**The Flourish Connector for Claude**

The Flourish Connector is a plugin that appears under the name "Flourish" in the Claude marketplace, at claude.com/marketplace/plugins/flourish-studio. Its tagline is "Turn data into interactive charts you can edit". According to its listing, the connector turns Claude into a chart-making assistant for real Flourish projects, meaning that the work ends up in the user's own Flourish account.

The user supplies two things. One is the data to be charted. The other is a description of purpose: the insight that the user wants to highlight or the story that the user wants to tell. The listing then describes four steps that the connector carries out. It chooses a suitable template, prepares the data, creates the visualization in the user's Flourish account, and hands back an edit link.

The listing also says what the connector does not deliver: "No screenshots or throwaway code." The result it describes is an interactive chart that can still be edited. That chart comes with access, collaboration, branding and publishing features, subject to one condition. The features are the ones that the user's plan includes, so what a given person can do in those four areas depends on the plan that they hold.